**`ToolError` (Anthropic TypeScript SDK)**

`ToolError` is an error class that a tool's `run` function throws to return structured content blocks as its error result, instead of only a string message. The beta tool runner catches it and sends the content back to the model with `is_error: true`. One exception applies: when a `ToolError` comes from a browser or computer toolset, only its text blocks are sent.

```ts
import { ToolError } from '@anthropic-ai/sdk/resources/beta/messages';

// inside a tool's run function
throw new ToolError([{ type: 'text', text: 'Failed to screenshot the page' }]);
```